A developer building a Model Context Protocol (MCP) server may want to offer reusable, structured messages and instructions for working with a language model, and let connected clients find them, fetch their contents, and fill in arguments to tailor them. The MCP feature for this is called prompts. It gives servers a standard method for publishing prompt templates, such as a code review template that takes the code to be reviewed as an argument.